Retrieval Augmented Generation (RAG) is a technique for using Claude with large documents. A RAG system breaks each document into smaller pieces, called chunks, ahead of time. When a question arrives, the system gives Claude only the chunks most relevant to that question and leaves the rest of the document out of the prompt. With a long financial report, for example, Claude would receive just the sections that matter for the specific query.